A technical writer, Oluwaseun, reviews drafts from a dozen engineers, and his feedback varies from week to week. He would like a short, fixed list of standards to hold each draft against.

Anthropic's Engineering plugin offers such a list in its `documentation` skill, which names five principles of technical writing:

1. Write for the reader
2. Start with the most useful information
3. Show, don't tell
4. Keep it current
5. Link, don't duplicate

They accompany the skill's goal of clear, maintainable documentation for different audiences and purposes. Oluwaseun can turn each into a review question. Does the draft know who is reading it? Is the main point at the top? Are there code examples, commands or screenshots? Is it up to date? Does it reference other docs where it might have copied them?